**Briefing: "From Code to Orchestration: Building with Claude in Amazon Bedrock"**

"From Code to Orchestration: Building with Claude in Amazon Bedrock" is a session listed on claude.com for the Code with Claude event in San Francisco. Its description set a length of 45 minutes and addressed attendees as the people doing the work during that time.

**Promised result.** According to the description, attendees would leave with "a working, team-tuned agentic dev environment on Bedrock." The phrase "dev environment" is short for development environment, and "Bedrock" refers to Amazon Bedrock, the platform named in the session title.

**Planned activities.** Three tasks were listed for the 45 minutes. Attendees would stand up Claude Code in Amazon Bedrock, meaning that they would get it set up and running there. They would teach Claude Code their team's conventions with CLAUDE.md. They would also turn their everyday workflows into reusable agent skills.

**Terms as the description uses them.** Claude Code is the tool being set up, and Amazon Bedrock is where the setup takes place. CLAUDE.md is the means of passing a team's conventions to Claude Code. Agent skills are the reusable form that a team's everyday workflows take once converted.

**Status of the claims.** The length, the three tasks and the result all come from the session's own description. They state what the session set out to do for attendees and are not a report of what attendees achieved.